**What happens to an idle virtual machine**

A few minutes without activity is enough for the virtual machine behind a Claude conversation to stop, at which point an encrypted snapshot preserves its disk. That machine belongs to a single conversation, and Anthropic manages it. Only conversations that require one, for work such as running code or handling files, receive it. This is the cloud sandbox of the unified Claude experience, the combined Chat and Cowork product for Claude Enterprise organizations.